**Q: I'm new to the QuickDesign CLI. How do I see which models are active, and how do I find out what a particular render will take before I run it?**

Listing and costing are separate commands. `quickdesign video models` lists the active video models, and `quickdesign image models` does the same for image-edit models. Running `quickdesign cost` alone shows all models grouped by category, and adding `--category video` narrows the output to video. To get the exact compute for one model with one set of parameters, pass the model's slug (its identifier) with a duration and a resolution.

```bash
quickdesign video models
quickdesign image models
quickdesign cost
quickdesign cost --category video
quickdesign cost <slug> -d <duration> -r <resolution>
```